**Study notes: levels of control in Claude Code, November to December 2025**

Claude Code releases from this period gave control over Claude's actions to three parties: the person at the keyboard, automated hooks and the organization.

**The person reviewing a plan.** Rejecting a plan became a chance to give direction in 2.0.57 (December 3, 2025), which added a feedback input where users could tell Claude what to change. Version 2.0.68 (December 12, 2025) smoothed the exit from plan mode, showing a simple yes/no dialog instead of an error when the plan was empty or missing.

**The person inspecting rules and settings.** Version 2.0.67 (December 12, 2025) made the `/permissions` command searchable, with the `/` keyboard shortcut filtering rules by tool name. The release also relocated thinking mode configuration to `/config`, enabled thinking mode by default for Opus 4.5, and had `/doctor` explain why the autoupdater was disabled.

**Hooks.** A `PermissionRequest` hook uses custom logic to approve or deny tool permission requests automatically, and it first appeared in 2.0.45 (November 18, 2025). Version 2.0.54, released on November 26, 2025, enabled these hooks to handle "always allow" suggestions and to apply permission updates.

**The organization.** Enterprise managed settings were supported as of 2.0.68. Enabling the feature required contacting the organization's Anthropic account team.

| Need | Feature | Version |
|---|---|---|
| Redirect a rejected plan | Feedback input | 2.0.57 |
| Find a rule by tool name | `/` in `/permissions` | 2.0.67 |
| Apply permission updates from a hook | `PermissionRequest` | 2.0.54 |
| Enterprise managed settings | Enabled through the Anthropic account team | 2.0.68 |